**Where do I find official agentic search scores for each Claude model, and how do I know what settings produced them?**

Use the per-model Claude model cards, which cover both needs. They list the published agentic-search scores, so they are the place to compare results across models. They also document the configuration with which each published benchmark number was produced. That second part matters if you are building your own harness on the Messages API, since configuration is a common reason outside evaluations score lower. As an example, someone adapting the Claude Cookbook's agentic search harness to BrowseComp would check the model card for the effort tier and compaction trigger behind the reported figure before attempting a strict reproduction.